**How do I keep my teammates and CI on the same Anthropic Terraform provider version?**

*I just started using the Anthropic Terraform provider. How do I stop my laptop and our pipeline from ending up on different releases?*

Commit the `.terraform.lock.hcl` file. When you run `terraform init`, Terraform selects the newest release of the Anthropic provider and writes that choice into `.terraform.lock.hcl`. With the file in version control, every machine that works from the repository uses the recorded release.

The pin holds until someone asks for an upgrade on purpose:

```bash
terraform init -upgrade
```

So the routine is to run `terraform init` once, check the lock file in alongside your configuration, and use the `-upgrade` flag only when you want to move off the recorded release.